**Q: I work at a university and keep hearing that Anthropic has learning material aimed at colleges. Is there one place where it's gathered?**

Yes. Claude Academy has a collection called Claude for higher education. It brings together three kinds of material: courses, guides, and workflows. The purpose of the collection is to build AI fluency across a campus, so it addresses the institution broadly and covers several roles, including faculty, students, researchers, and the teams bringing Claude to their institution. If you want a first step, the collection marks three courses as "Start here": AI Fluency for educators, AI Fluency for students, and Claude 101.